Priya has just taken over marketing at a pet food company and inherited a Facebook and Instagram ad account that someone else built. She doesn't know whether it was set up well and wants a full check before she touches anything.

The `meta-account-audit` skill, part of the Meta Ads Skills by PaidSync.ai plugin on the Claude marketplace, audits a Meta ad account end to end. One thing it examines is whether each ad set can exit learning on its optimisation event, the action the ad set is optimised for. It also goes through the attribution settings, the campaign structure and the budget split. Priya can run the audit from her Ads Manager exports or live through the bundled PaidSync connector. PaidSync.ai's listing says the skills ask for approval before any change.